**Starting a new project that toggles Claude's tools**

New code that shows or hides tools during a Claude API conversation should avoid the header and block shapes of earlier previews, since those are deprecated. Three pieces make up the current beta. The blocks are `tool_addition` and `tool_removal`. The SDK namespace with types for them is `client.beta.messages`. The header is either `mid-conversation-tool-changes-2026-07-01` (by reference, and the only one on Bedrock Mantle and Vertex) or `inline-tools-2026-09-15` (by value or by reference). Claude Sonnet 5 does not support the feature.

```python
{"type": "tool_removal", "tool": {"type": "tool_reference", "name": "get_weather"}}
```